**Where "extra usage" went in Claude Code**

Users looking for the phrase "extra usage" in Claude Code's command-line text will see "usage credits" in its place from version 2.1.144 onward. Typing `/extra-usage` continues to work after the change, so existing habits are not broken. The command's current name, introduced by that release to match the new wording, is `/usage-credits`.